A VS Code user who wants to look over a plugin marketplace's install or update command and then run it can do so from the Manage plugins dialog, as of Claude Code 2.1.290. The same user will see timestamps on messages without enabling anything, since that version made them visible by default. Hiding them again is done through the setting named Claude Code: Show Message Timestamps.